A platform engineering manager prefers to build his team's tooling on features that have left the trial stage. He read in mid-August 2026 that records of his developers' coding sessions with Claude could be retrieved, but only as a beta, and he asks whether that label still applies.

It was lifted about two weeks after the launch. Anthropic first announced Compliance API coverage for Claude Cowork and Claude Code on August 11, 2026, in beta for Claude Enterprise customers. The Compliance API lets compliance and security teams pull content and metadata about Claude use. In an update dated August 26, 2026, Anthropic said that coverage was now generally available for Cowork on desktop, web, and mobile, and for Claude Code in the CLI and desktop app. Those are the surfaces the manager can count as generally available.